Late in a cleanup task, a site reliability engineer named Kenji is scripting the retirement of several Claude Managed Agents agents. His draft has blank spots where the API version and the beta flag belong, and he does not want to guess the dates.

The beta Archive Agent endpoint of the Claude API, `POST /v1/agents/{agent_id}/archive`, has example requests that all pair the same two values: `anthropic-beta: managed-agents-2026-04-01` and `anthropic-version: 2026-10-21`. The pair appears unchanged in the examples for the Claude API, for Claude Platform on AWS and for Google Cloud (Anthropic managed). Both headers are listed as optional, but Kenji copies them as shown:

```bash
curl https://api.anthropic.com/v1/agents/$AGENT_ID/archive \
    -X POST \
    -H 'Content-Length: 0' \
    -H 'anthropic-version: 2026-10-21' \
    -H 'anthropic-beta: managed-agents-2026-04-01' \
    -H "Authorization: Bearer $ANTHROPIC_API_KEY"
```